Each time a hedge fund launches a research project, a workflow adds Claude to the project's Slack channel and names where sessions should run, all in one request. The workflow watches for `runner_pool_restricted` so that it can notify an owner, but one refusal slips past with a different code.

The request named a restricted pool, a self-hosted runner pool that only some members may use. The Claude Tag API (beta, Claude Enterprise organizations only) normally answers such a request with `400` and `runner_pool_restricted`. When the refused request also set the channel up, the `error_code` is `slack_channel_set_up_settings_refused` instead.

The workflow should check for both codes. A refused `reply_mode` in a request that set the channel up carries the same setup code, so that code alone doesn't point to the pool. To place the channel on the restricted pool, an organization owner moves it in claude.ai.